# Case study: translating customer reviews with Claude Sonnet 5.6 and the Python SDK

A travel site receives hotel reviews in many languages and wants a one-sentence English summary of each. Every review is an independent job: one request in, one answer out. That shape pointed the team to the Messages API, the direct route to Claude models that suits single-turn responses and low-level control. Claude Managed Agents, a prebuilt agent harness on managed infrastructure, targets complex, long-running agents, and nothing here runs long.

Language coverage did not narrow the model list. Claude Fable 5.2, Opus 5.6, Sonnet 5.6 and Haiku 5.5 are all multilingual, all take text and images as input, all return text, and all support tool use. The photos attached to some reviews could therefore be sent to any of the four later on.

The team chose Claude Sonnet 5.6 (`claude-sonnet-5-6`), the everyday-task model with the best combination of speed and intelligence. They noted Claude Haiku 5.5 (`claude-haiku-5-5`) as the alternative if volume grows and latency starts to matter, because it is the fastest model and is aimed at that kind of load.

The request needs three things: a model, a ceiling on tokens, and the messages.

```python
import anthropic

client = anthropic.Anthropic()
review = "La chambre était calme et très propre."
message = client.messages.create(
    model="claude-sonnet-5-6",
    max_tokens=1024,
    messages=[{"role": "user", "content": f"Summarize in one English sentence: {review}"}],
)
print(message.content)
```

The developers used Anthropic's Python client SDK rather than raw HTTP calls because streaming, retries and error handling come built into it, as they do in the company's other client SDKs.